**Questions a platform team asks before adopting self-hosted Claude Managed Agents on Kubernetes**

*How do we get the software?* Access to self-hosted Claude Managed Agents goes through your Anthropic account team, and that includes the download of the release archive. Someone who belongs to a Claude Console organization that already has access signs in to the Claude Console and switches to that organization.

*What does the archive deploy?* It holds two Helm charts, `cma-server` and `cma-sandboxes`. Together they run the whole stack on your cluster. The PostgreSQL database is the exception: neither chart contains it, so you supply PostgreSQL 16 or later at an address the cluster can reach.

*Is Google Kubernetes Engine mandatory?* No. The installation procedure is written for Google Kubernetes Engine (GKE), and another kind of cluster follows the same steps with different cluster prerequisites and a few different chart values.

*Will our existing cluster do?* It must run Kubernetes 1.30 or later and have three things. The first is the Agent Sandbox controller, which GKE offers as the Agent Sandbox add-on. The second is nodes that run gVisor, which on GKE means a GKE Sandbox node pool. The third is a network plugin that enforces NetworkPolicy, either Dataplane V2 or Calico on GKE.

*Can a developer with rights in one namespace run the install?* The install creates namespaces, Roles, and a ClusterRoleBinding, so it takes cluster-admin rights or the equivalent.

*How does the server reach a model?* It makes model calls with a Claude API key that you provide. A different inference provider is also possible.

*Where do the images come from?* You build them and push them to a registry that the cluster can pull from.